The admin page of a car-wash subscription app is written in TypeScript. It currently downloads every launch of the nightly billing-summary agent and discards the good ones in the browser, just to display a handful of failures.

Claude Managed Agents (beta) can filter at the API. Each trigger attempt of a scheduled deployment is stored as a deployment run, and `has_error: true` restricts the list to failed ones. In the TypeScript SDK the resource is spelled `deploymentRuns`, while the parameters stay in snake case:

```typescript
for await (const run of client.beta.deploymentRuns.list({
  deployment_id: deployment.id,
  has_error: true,
})) {
  console.log(run.created_at, run.error?.type, run.error?.message);
}
```

For a shell check without the SDK, the raw HTTP equivalent is `GET /v1/deployment_runs?deployment_id=...&has_error=true`. That request must carry the header `anthropic-beta: managed-agents-2026-04-01`.